**I assumed my organization's Admin API key could do any admin task, so I planned to use it to archive a federation rule. Is that right?**

No. The Claude API's Archive Federation Rule endpoint, `POST /v1/organizations/federation_rules/{federation_rule_id}/archive`, does not accept Admin API keys. It requires an OAuth access token with the `org:admin` scope, and there are two ways to get one. The first is to log in with that scope:

```bash
ant auth login --scope org:admin
```

The second is to obtain the token from a workload identity federation rule. Whichever route you take, pass the resulting OAuth token as the bearer credential in the `Authorization` header.